**The 300-second ceiling on a computer-tool pause**

Three hundred seconds is the longest pause that a single call can request from the waiting action in the Claude API's beta computer toolset. The length of the pause is given as a number of seconds in a field called `duration`. This action is the `wait` tool, and its input is described by `BetaComputerWaitInput` in the beta Messages reference. A call at the limit:

```json
{
  "type": "tool_use",
  "id": "example_id",
  "input": { "duration": 300 },
  "name": "wait",
  "toolset_name": "computer"
}
```